During code review, a team lead at an online retailer spots a colleague's logic that sorts access roles into two piles: the ones Anthropic supplies, and "everything else," which it labels as the company's own. She asks whether that shortcut is safe. It is not. The roles come from the `anthropic_beta_rbac_roles` data source of the Anthropic Terraform provider (public beta), where each item's `source` attribute says whether the RBAC Role is built-in or custom. It does so through two nested attributes, `built_in` and `custom`.

The provider's documentation warns: "More values of `type` may be added, so do not treat every role that is not `built_in` as `custom`." Her fix is to have the code look at `source.custom` directly to identify custom roles, and to leave room for roles that are neither `built_in` nor `custom`.